For unattended work on self-hosted Claude Managed Agents, equip the agent only with tools that run without approval, and tell it in the first message of the run that no one is available for questions. The reason is that a scheduled deployment's run can halt to wait for a person, and waiting for approval can occupy a worker for an hour.